Three seconds is the time limit for answering a Zoom webhook, and the expected reply is HTTP status 200. In Express.js that reply is sent with `res.status(200).send();`. The guidance, worded "Always respond with 200 within 3 seconds", comes from `webhook-server.md`, the webhook server example in the rest-api skill of the Zoom plugin in Anthropic's knowledge-work-plugins GitHub repository.